Someone who keeps studies in Listen Labs may want to look through them, retrieve the response data, check how a study was designed, or bring up insights from its analysis while working in Claude. The plugin built for those four tasks appears in the Claude marketplace as Listen Labs, and its tagline reads "Analyze user insights from Listen Labs."